**Telemetry destinations in the Anthropic SDK for Rust 0.2.0**

Telemetry destinations became available outside beta in version 0.2.0 of the Anthropic SDK for Rust (2026-12-16). As a breaking change, the beta telemetry destinations resource stopped sending a beta value by default and took on the same fields as the generally available API. `last_error`, `last_error_at` and `last_success_at` moved from directly under `delivery_health` to `delivery_health.traces`, and `BetaDeletedTelemetryDestination` replaced `id` with `telemetry_destination_id`.